**Q: I'm new to sales and keep hearing about "signals." What counts as a signal in Draup for Sales?**

In Draup for Sales, a plugin listed in the Claude marketplace, signals are news and events about an account, meaning a company that a seller is researching. Draup's listing gives five examples: launches, partnerships, acquisitions, investments and leadership changes. The listing introduces them with "such as," so they illustrate the category. A seller could ask the assistant whether a target company has recently made an acquisition or changed its leadership, and the answer would be grounded in Draup's proprietary data. Spotting why-now triggers is one of the typical uses that the listing names.